A veterinary clinic's PHP app turns receptionists' free-text notes into owner records. The developer already has Claude returning JSON that matches a class, but a long chain of `if` statements afterwards checks that the email looks like an email and the age is sensible.

Those rules can live on the properties. For Claude's structured outputs, where a response follows a JSON schema, the Anthropic PHP SDK provides the `#[Constrained]` attribute, imported from `Anthropic\Lib\Attributes\Constrained`:

```php
use Anthropic\Lib\Attributes\Constrained;
use Anthropic\Lib\Concerns\StructuredOutputModelTrait;
use Anthropic\Lib\Contracts\StructuredOutputModel;

class Profile implements StructuredOutputModel
{
    use StructuredOutputModelTrait;

    #[Constrained(description: 'Age in years', minimum: 0, maximum: 150)]
    public int $age;

    #[Constrained(format: 'email')]
    public string $email;
}
```

Each attribute sits directly above the property it restricts, and one attribute can carry several named arguments. Here `description` and `format` travel in the schema for the API to enforce, while the SDK itself checks the response against `minimum` and `maximum`.